**Q: Since client-side tools run in my code, I take it I get to name them and pick their arguments, like any tool I'd write myself?**

Not for the Anthropic-provided ones on the Claude API. "Client-side" describes where a call executes, not who designs the tool. For bash, text editor and memory, Anthropic defines three things: the tool's name, its schema, and the pattern in which Claude uses it. Anthropic also provides reference implementations.

Execution is what belongs to you. When Claude emits a call to one of these tools, your harness, the application code that receives tool calls, has to carry it out. In short, you implement against Anthropic's definition instead of inventing the interface.